A music-theory tutor's developer wants to send less of Claude's past reasoning. The plan is to keep thinking from the harmony lessons in turns 1 and 5 and drop it from the small talk in turns 2 through 4.

That pattern breaks on Claude models with preserved thinking, such as Claude Opus 5.5. Every thinking block records the one it was produced after, so a hole in the middle invalidates the blocks that follow, and the Claude API request can get a 400 error. A filter that skips only some empty-looking blocks makes the same kind of hole.

Three omissions work: the oldest blocks, the newest blocks, or all of them. Here the tutor could drop turns 1 through 4's thinking and keep turn 5's. Claude loses whatever reasoning is omitted, and a block that has been left out must stay out on later requests.